No per-workload or per-vendor audience needs to be chosen when SPIFFE workloads authenticate to the Claude API. A workload fetching its JWT-SVID (its SPIFFE identity issued as a signed JSON Web Token) always asks for `https://api.anthropic.com`. On Anthropic's side of Workload Identity Federation, the federation rule written for that workload carries the identical string, and the field that holds it is the rule's `audience` matcher.